**When an `always_ask` call skips your callback**

In the TypeScript Claude Agent SDK, a custom tool given `permission_policy: "always_ask"` (v0.3.301 or later) may have some calls approved without `canUseTool`, your approval callback, deciding them. This can happen under `auto` or `plan` permission mode, where the auto mode classifier is able to approve some such calls. The fix is an annotation written out on the tool: `destructiveHint: true`. Relying on the hint's usual `true` default fails here, because `always_ask` calls read an unset value as `false`.

```typescript
// fifth argument to tool()
{ annotations: { destructiveHint: true } }
```